**I picked a content block delta, but where's the string?**

*New to this. `TryPickContentBlockDelta` gives me a `delta` variable while streaming from Claude in C#, and I don't know how to get words out of it.*

You are halfway there. In the Claude API C# SDK, getting text from a `RawMessageStreamEvent` (one event of a stream) takes two checks:

```csharp
if (streamEvent.TryPickContentBlockDelta(out var delta) &&
    delta.Delta.TryPickText(out var text))
{
    Console.Write(text.Text);
}
```

The first call picks the content block delta event, which carries an incremental piece of a content block. The second call, made on `delta.Delta`, picks the text delta. The string itself is in `text.Text`. This suits live display; for the complete reply, use the final `Message` that the SDK builds rather than joining deltas yourself.